**Q: Piping install.sh into bash. How do I tell it which Claude Code version I want?**

Add `-s` to `bash` and put the argument after it. On macOS, Linux, and WSL, the Claude Code native installer accepts a release channel name or an exact version number this way.

For the stable channel (typically about a week old, skipping releases with major regressions):

```bash
curl -fsSL https://claude.ai/install.sh | bash -s stable
```

For one particular release, here 2.1.89:

```bash
curl -fsSL https://claude.ai/install.sh | bash -s 2.1.89
```

If you install from a channel, that channel also becomes your default for auto-updates. Plain `| bash` with nothing after it installs the latest version.